**Q: I just became an engineering manager, and I keep hearing that teams should rework their processes around agentic coding. There are so many processes, though. Where would someone from the Claude Code team say to begin?**

Fiona Fung, Director of Engineering for Claude Code and Claude Cowork, gave one main takeaway at Code w/ Claude SF 2026: "pick your noisiest workflow." By noisiest she meant the workflow that costs the most, the one you might be dreading, or the one your team doesn't look forward to. She suggested two questions in order. First, ask whether that workflow is still serving its purpose. If it is, ask whether you can automate it.